`https://api.anthropic.com/v1/messages` is the endpoint of Claude's Messages API, and a raw HTTP call reaches it with the `POST` method. In the Claude Platform quickstart, two headers travel with that call for both ways of authenticating, an API key and an access token from an `ant` CLI sign-in: `content-type: application/json` and `anthropic-version: 2026-10-21`. This example uses an API key.

```bash
curl https://api.anthropic.com/v1/messages \
  -H "content-type: application/json" \
  -H "x-api-key: $ANTHROPIC_API_KEY" \
  -H "anthropic-version: 2026-10-21" \
  -d '{
    "model": "claude-opus-5-6",
    "max_tokens": 1000,
    "messages": [{"role": "user", "content": "Name three uses for a spare laptop."}]
  }'
```